**Adding a follow-up request to a running tool conversation in Go**

Suppose a tool runner from the Anthropic Go SDK (`client.Beta.Messages.NewToolRunner`) is answering a weather question and you want Claude to check London as well. There are two ways to put the new user message into the conversation. The first uses direct field access, appending to the `Messages` slice inside the exported `Params` field. The second passes the message to the convenience method `AppendMessages`. Use one or the other for a given message.

```go
msg := anthropic.NewBetaUserMessage(
	anthropic.NewBetaTextBlock("Now check the weather in London too"),
)

runner.Params.Messages = append(runner.Params.Messages, msg)
// or: runner.AppendMessages(msg)
```